**Three jobs that a CRM connection to Zoho leaves open**

Mail, calendar and revenue data each need their own source in Anthropic's Small Business plugin, even after a business has connected a system that stores its contacts, leads, deals and activity. The plugin's CRM-of-record reference, a shared file in the knowledge-work-plugins repository, makes this point about Zoho CRM. It lists those four kinds of records as what Zoho holds, and states that Zoho does not stand in for a mail connector, a calendar or a revenue source.